A game studio's build engineer wants an agent that inspects the codebase overnight and never edits a file. His first attempt was a sentence in the prompt asking it not to change anything.

The Claude Agent SDK for Python offers something firmer in `ClaudeAgentOptions`, where two similar-looking lists do different jobs. `tools` decides which built-in tools exist for the agent at all. `allowed_tools` decides which tool calls run without a permission prompt. To make an agent read-only, he restricts `tools`, as the Claude Cookbook scheduled repository reviewer does:

```python
options = ClaudeAgentOptions(
    cwd=str(repo),
    tools=["Read", "Glob", "Grep"],
    allowed_tools=[f"Read(/{repo}/**)", "Glob", "Grep"],
    permission_mode="dontAsk",
)
```

Here `repo` is the repository's absolute path. With only `Read`, `Glob` and `Grep` in `tools`, the agent has no write tool to call, and `allowed_tools` then pre-approves the reads the overnight job needs.